Inference hooks don't have to block anything. A Claude Enterprise organization's AI security server, which receives each governed transcript before inference, can archive it on arrival and reply the same way every time:

```json
{"action": "allow"}
```

The result is real-time archival that is pushed to the organization, an alternative to polling the Compliance API. Prompt telemetry is a second non-blocking use, measuring how the organization uses Claude at the moment of use.